# Pull request: upgrade the desktop automation agent to Claude Mythos 5.2

**Summary.** Moves our Python Messages API agent off Claude Mythos 5. It runs on the Claude API. Claude Mythos 5.2 is available only to organizations verified through Anthropic's verification programs, and our access is confirmed.

**Model ID**

```python
model = "claude-mythos-5"  # Before
model = "claude-mythos-5-2"  # After
```

**Forced tool choice removed.** The planning step forced a call through `tool_choice`. The forced values `any` and `tool` return a 400 error on Claude Mythos 5.2. The step now uses `{type: "auto"}`, an explicit instruction to call the tool, and `strict: true` on the tool. JSON outputs would have been the other accepted replacement. Note for anyone reusing this code in an organization with customer-managed encryption keys: Claude Mythos 5.2 offers neither strict tool use nor JSON outputs there, so keep `auto` with the instruction and validate the tool input in code.

**Computer use tool replaced.** Claude Mythos 5.2 returns a 400 error for `computer_20251124` everywhere except Amazon Bedrock. We now declare `computer_toolset_20260801`, and the agent loop is updated for the toolset.

**Advisor model changed.** With the advisor tool (beta), the executor is the model that runs the request and the advisor is a second model named in its own `model` field. A Claude Mythos 5.2 executor needs `claude-mythos-5-2` or `claude-fable-5-2` in that field. This change uses `claude-mythos-5-2`.

**Follow-up tasks**
- Repeat the effort sweep, which compares effort levels on our own evals.
- Record new cost and latency baselines.
- Review the system prompts, skills and other instructions inherited from earlier models.